In the Claude Messages API, a thinking block contains one of two things: a stretch of Claude's reasoning or a single progress update. Whenever Claude thinks, these blocks lead the response's `content` array, and `text` and `tool_use` blocks come after them. Their number isn't fixed: a response may include none, exactly one, or several consecutive ones. Server tools add one more position, since further thinking blocks can appear after a tool result within that same response.